Rafael is designing an optional sign-in add-on for the Model Context Protocol (MCP). A teammate suggests cutting corners on security for now, reasoning that nobody is forced to adopt the add-on.

Being optional gives no exemption. The add-on is an MCP extension, meaning an optional addition to the specification that defines capabilities beyond the core protocol. Under SEP-2133 (Final, created 2025-01-21), extensions MUST implement all related security best practices in the area that they extend. This is a MUST, and it covers all related practices, not a chosen few.

For Rafael, the area being extended is authentication, so his design has to implement the security best practices related to authentication. An extension touching another area, such as transport, answers to the practices related to that area. SEP-2133 is a historical record of the accepted design, so he should also consult the current MCP specification.